**Reading the Python token request in Okta federation with the Claude API**

The first network call in Workload Identity Federation with Okta goes to Okta. This Python function makes it:

```python
import os
import httpx2


def fetch_okta_token() -> str:
    response = httpx2.post(
        f"{os.environ['OKTA_ISSUER']}/v1/token",
        data={
            "grant_type": "client_credentials",
            "scope": "anthropic.access",
            "client_assertion_type": "urn:ietf:params:oauth:client-assertion-type:jwt-bearer",
            "client_assertion": build_signed_client_assertion(),
        },
    )
    response.raise_for_status()
    return response.json()["access_token"]
```

`build_signed_client_assertion()` stands for code that builds an RFC 7523 assertion JWT signed with the Okta app's private key.

**The grant.** `client_credentials` is the OAuth 2.0 grant through which an Okta service application receives a signed JSON Web Token (JWT) from the `/v1/token` endpoint.

**The scope.** The `scope` line cannot be dropped, because Okta rejects a `client_credentials` request with no granted scope. `anthropic.access` is an example; the custom authorization server must have at least one scope that the service app can request.

**The return value.** The JWT that comes back is then exchanged with Anthropic for a short-lived access token. In the Anthropic Python SDK, you pass the function as `identity_token_provider` to `WorkloadIdentityCredentials`. Since the flow has these two legs, the workload needs a route to Okta's token endpoint and another to `api.anthropic.com`.

**A caution about DPoP.** For this example, the Okta application's Demonstrating Proof of Possession (DPoP) requirement might need to be disabled. The code shows only one way to authenticate to Okta, and the production configuration should satisfy your organization's own security guidance and requirements.